A trivia-night question service added a new Claude workspace for pub clients, sharing the company's AWS-held encryption key with two older workspaces. After an alert, the developer tests one older workspace, gets a reply, and wonders why pub clients still see errors.

With a customer-managed encryption key on Claude Platform, access isn't all-or-nothing. A key management service (KMS) can allow one workspace and refuse another, as happens under an AWS key policy that lists workspaces. A result from one workspace therefore doesn't settle the rest, and the Admin API's validate call tests one workspace at most.

After an `external_key.failed` or `external_key.recovered` organization webhook event (beta on the Claude API), he lists workspaces with `include_default=true`, selects those with the key's ID in `external_key_id`, and sends a Messages API request in every one. Each request uses an API key that can act in that workspace.